**Common features for everyone, extras for some, in Claude Enterprise**

When every member should have web search, memory, and projects but only certain people should have Cowork, two layers of custom roles do the job. Everyone joins an "All Users" group tied to a "Standard Access" role. The selected people also join a further group tied to a role like "Cowork Enabled", which adds Cowork and nothing else. Claude Enterprise recommends this arrangement for most organizations, and it is called the base plus additive roles pattern.